A consultant who sets up Anthropic's Small Business plugin for shop owners is puzzled: each step of a report looks right alone, yet the finished report is wrong. She wants to know what such failures have in common.

The plugin's chain-seams guide (`small-business/shared/chain-seams.md` in the `anthropics/knowledge-work-plugins` repository) covers defects at seams, the joins where one skill hands work to the next. It says they share one shape: a figure that is true in one skill's world is carried into another skill's world and read as true there too. In its example, whole-company revenue is handed to a growth skill, and a real 4.7× ad return reports as 194×.

The guide calls this the same mistake as the one in `absent-is-not-zero.md`, "one level up." In that file's case, a hole in the data was read as a fact about the business.